**Skill content lifecycle in Claude Code**

The rendered `SKILL.md` content of a Claude Code skill, meaning its text after substitutions such as arguments are filled in, enters the conversation as a single message when the user or Claude invokes the skill. It remains there across later turns. The persistence covers the instructions but not the `allowed-tools` grant, the frontmatter field that lets Claude use listed tools without approval prompts. Claude Code does not re-read the skill file on later turns, so guidance meant to apply throughout a task should be written as standing instructions rather than one-time steps.